**Q: Signing in to the local Microsoft 365 connector in Claude Desktop on 3P gives "Couldn’t reach login.microsoftonline.com through your organization’s proxy". What's broken?**

The trouble lies with the proxy that your `egressProxyPacUrl` script names for that host. One of four things is happening:

- The proxy is unreachable.
- It blocks `login.microsoftonline.com`.
- It requires a sign-in of its own.
- It presents a certificate that the connector doesn't trust.

There are two ways out. You can correct the problem at the proxy itself, or you can change the script so that the traffic bypasses the proxy.